**`nftables.service` is installed on my Claude Code runner VM but inactive. Can I ignore it when I add the Agent Proxy egress rule?**

No, being installed is enough to matter. On a self-hosted runner's Linux VM behind the self-hosted Agent Proxy (public beta), add this line at the end of that service's config, such as `/etc/nftables.conf`:

```text
include "/etc/claude-runner-egress.nft"
```

Add it before you load the runner egress rule, the nftables ruleset that limits the runner's outbound traffic. Without the line, a later start or reload of `nftables.service` leaves runners that are already running with no egress rule at all. The requirement is the same whether the service is active or inactive today.